**Q: My understanding is that every message search through the Slack plugin needs the user's consent first. Correct?**

No, only one of the two message search tools needs it. The slack-search skill, part of the partner-built Slack plugin in anthropics/knowledge-work-plugins, describes them this way:

- `slack_search_public` searches public channels only and does not require user consent.
- `slack_search_public_and_private` searches all channels, including private channels, DMs (direct messages) and group DMs, and it does require user consent.

A search that stays within public channels can therefore go ahead without consent. When private channels have to be included, the skill says to use `slack_search_public_and_private` and repeats that this tool requires the user's consent.